After updating Claude Code, a data analyst finds that an MCP server in her user configuration no longer picks up its login headers. She always launched Claude Code from the folder that held her token script and called the script by a relative path.

That script is a `headersHelper`, the command Claude Code runs to generate headers when it connects to an MCP server. Before v2.1.238, Claude Code ran the helpers of user-scope servers from the directory it was started in, which is why her habit worked. It now runs them in the configuration directory, which is `~/.claude` unless `CLAUDE_CONFIG_DIR` is set.

The same directory, and the same change, applies to servers in managed MCP, claude.ai connectors, and agent files from outside the project, including one from an `--add-dir` directory. She can give the script as an absolute path or put it on `PATH`.